**My main agent's model supports async tools, so I'm set, right? The agents it delegates to shouldn't matter.**

They matter too. Async tools, the Claude Managed Agents (beta) feature that lets an agent keep working while tool calls run, has four prerequisites:

1. A configured agent whose model supports async tools. You have this one.
2. A supported model on every predefined agent that your agent lists for subagents or workflows. This is the check you were about to skip.
3. An agent environment.
4. The latest version of the SDK or the CLI.

Go through the predefined agents your main agent lists and confirm each one's model, then update your SDK or CLI before you create the session.